A consulting firm's rollout tool records the state of each Slack channel where Claude is configured. Whenever a request returns `409`, the tool marks the channel as unchanged.

That rule is usually right for the Claude Tag API (beta, for Claude Enterprise organizations only), since a `409` normally leaves all requested changes unmade. Two cases break it.

The first involves a setup request, the call that sets up a Slack channel. It might have set the channel up despite the conflict, and in that case it returns the code `slack_channel_set_up_settings_conflict`. The tool should look for this value in `error.details.error_code`.

The second involves the reply mode of a channel shared across workspaces of an Enterprise Grid. A change to that mode might have taken effect, so the tool should read the channel before recording its state.